Moving a ferry timetable service to a new hosting provider means retyping its firewall rules, and the developer would prefer not to carry over dead ones. The export contains several entries that start with `34.162` and are tagged as belonging to Anthropic.

Those entries date from an earlier setup. Anthropic has phased out five outbound addresses, meaning addresses from which it used to connect to customer systems, and no longer uses them:

```text
34.162.46.92/32
34.162.102.82/32
34.162.136.91/32
34.162.142.92/32
34.162.183.95/32
```

The developer should leave all five out of the new firewall and delete them from any IP allowlist that still holds them. If the ferry service still restricts connections from Anthropic services, the fixed outbound IPv4 ranges to allow are `160.79.104.0/21` and `153.61.208.0/20`.